Exit code `1` after an MCP gateway test in self-hosted Claude Managed Agents marks a failed run, and the line beginning `check-gateway:` states the problem. To see how the gateway answered each valid or invalid agent token, read the per-request lines, one for every request sent. Code `0` accompanies a pass, whose line opens with `check-gateway: PASS`. The command that reports this way is `cma-server check-gateway`.